**Q: Can I count on the Claude Agent SDK to stop a destructive delete like `rm -rf ~` while in `bypassPermissions` mode?**

Only partly. In the `bypassPermissions` permission mode, a removal that Claude Code recognizes as targeting a critical path goes to your `canUseTool` callback, the function that handles approvals. That protection has three gaps. The check that recognizes critical-path removals can miss some commands. The critical-path removal prompt can be turned off. And under the sandbox's auto-allow mode, some critical-path removals in inline scripts run without reaching the callback.

Claude has full system access in this mode, which is meant only for controlled environments where you trust all possible operations.